Omar's logs for a document pipeline show many failed token counts that all say "400", and he cannot tell them apart. He has started matching on fragments of text, which is fragile.

The Claude API's beta `POST /v1/messages/count_tokens` endpoint has its own error codes, and each appears in the response body as the value of `error.details.error_code`. Many codes share one HTTP status: `tool_name_conflict` and `media_processing_failed`, for example, both come with 400. Logging the code separates them. With a response body saved to a file, he can extract it like this:

```bash
jq -r '.error.details.error_code' response.json
```

The endpoint, like any method of the Claude API, can also return the general HTTP errors. Omar's handler therefore needs a branch for failures that are not among the endpoint-specific codes.